**Q: What does Claude's Design plugin actually cover? Is it just for developer handoff?**

Handoff is only one part of it. The Design plugin for Claude is meant to accelerate design workflows from exploration through to pixel-perfect specs, and it spans six areas: critique, design system management, UX writing, accessibility audits, research synthesis and dev handoff. A designer can therefore use it early in a project, when making sense of user research or critiquing a direction, and again at the end, when preparing specs for engineers. If an admin manages plugins in your organization, the Design plugin may not be available to you yet.